Each time a product owner at a ticketing company wants to change the checkout screen, she must wait for several teams to agree on one shared release, since a mistake could break payments. Everything lives in a single large application on the company's own servers.

Anthropic's Code Modernization Playbook calls the remedy architecture transformation: moving from monolithic, on-prem structures like hers to microservices and cloud-native patterns. According to the playbook, this lets system components be scaled and deployed independently. Teams can then update customer-facing features without putting core transaction processing systems at risk. Development teams can also work autonomously, free of the coordination overhead that monolithic systems require, which the playbook says speeds delivery and reduces the risk of conflicting changes.